**On what authority was scan project access changed?**

Someone who alters membership of a Claude Code Security scan project may act as its owner (`"owner"`), as a member added individually (`"member"`), or because the project is shared with their organization (`"organization_share"`). They may instead administer the organization's security scanning (`"organization_admin"`), or hold an all-projects capability like "Manage all projects" that reaches every project in their workspace (`"organization_capability"`). The value `"unspecified"` also exists. The Compliance API's `GET /v1/compliance/activities` reports this in the optional `access_via` field of `claude_code_security_scan_project_member_updated`.